**Two Engineers Talk Through `ant` Output Formats**

Mira had just installed `ant`, the Claude API's command-line tool, and brought her first results to Dev.

**Mira:** I ran `ant models list` and got an interactive screen where I expected text.

**Dev:** That's the interactive explorer, a fold-and-search view for big responses. Expand and collapse nodes with the arrow keys, search with `/`, and quit with `q`. List and retrieve commands open it whenever they write to a terminal. Pipe the same command and you get indented JSON. You can also request it with `--format explore`.

**Mira:** Does creating something open it too?

**Dev:** No. Commands that create or modify resources use `auto`, which prints indented JSON. The `--format` flag overrides either default:

```bash
ant models retrieve --model-id claude-opus-5-6 --format yaml
```

**Mira:** What else does that flag accept?

**Dev:** There are seven values: `auto`, `json`, `jsonl`, `yaml`, `pretty`, `raw` and `explore`. Be careful with `pretty`. It puts a box around the response for a person to read, so it isn't JSON. Both `auto` and `json` are.

**Mira:** My tooling reads YAML. What do I get from a list?

**Dev:** A single YAML list that a parser can load, holding the list's items or a stream's events. If you add `--raw-output`, strings chosen by a `--transform` path print as plain lines instead.

**Mira:** And the colors vanished when I piped it.

**Dev:** Standard output is colored only on a terminal unless you say otherwise. `--color` and `--no-color` force the choice and beat `NO_COLOR`, though neither beats `FORCE_COLOR`.